Short prompts deserve a second look when a workload leaves Claude Opus 4.8 for Claude Fable 5.2. A 600-token prompt was below the caching threshold on the older model, but the same code pointed at `claude-fable-5-2` can start creating cache entries for it. A 400-token prompt remains too short on both. The difference comes from the minimum cacheable prompt length for prompt caching: 1,024 tokens on Claude Opus 4.8 and 512 tokens on Claude Fable 5.2.